**Q: Which parts of the Anthropic Terraform provider repo can I edit without triggering a breaking-change finding, and does anything ever get just a nit?**

REVIEW.md in anthropics/terraform-provider-anthropic treats a change as not breaking when it is confined to `docs/`, `examples/`, tests, CI, `tools/`, `scripts/`, message wording or debug logs. The `docs/` directory is rendered from the schema descriptions by `scripts/generate-docs`. Nits do exist: mild cases get a nit rather than silence, so the reviewer still mentions them. The file gives two examples. One is a new default that makes every resource plan one update, and the other is `UseStateForUnknown` dropped from a computed attribute.